**Q: Our portfolio companies send their financials as PDFs as often as spreadsheets. Does portfolio-monitoring in the Valuation Reviewer plugin only read Excel?**

It isn't limited to Excel. The `portfolio-monitoring` skill, part of the Valuation Reviewer plugin in the Claude marketplace, ingests financial packages in both Excel and PDF form, and those packages can be monthly or quarterly. Its purpose is to track and analyze how portfolio companies are performing against plan. From the packages it takes in, the skill extracts KPIs (key performance indicators), flags variances to budget, meaning places where results differ from budgeted figures, and produces summary dashboards.